A software developer at a law firm wants to contribute to Anthropic's open legal tooling on GitHub and expects to spend her time writing and debugging programs. She asks what the project actually contains.

The repository, `anthropics/claude-for-legal`, is a Claude Code plugin marketplace, meaning a collection of installable plugins listed in one manifest. It holds twelve first-party legal plugins, among them `commercial-legal` and `privacy-legal`. It also carries one vendor plugin, CoCounsel, and five managed-agent cookbooks, which are configurations for Claude Managed Agents.

Her expectation needs adjusting. The repository's `CLAUDE.md`, its guidance file for contributors, says that most work there is not application code. It consists of editing prompt content (skills, agents and hooks), plugin metadata, or cookbook config.